**A redesign that leans on someone else's look**

A veterinary-clinic scheduling product is adding an agent that sorts appointment requests. The founder suggests dropping the company logo from that screen and styling it like an Anthropic app, hoping clinics will trust it more.

The agent runs on Claude Managed Agents (in beta), and its branding guidelines for partners rule this plan out. A partner's product should maintain its own branding and should not appear to be Claude Code, Claude Cowork, or any other Anthropic product. The last category is broad: avoiding those two names is not enough if clinic staff would still assume that Anthropic made the scheduler.

The developer keeps the company's logo and visual style on the new screen. If the team wants to mention Claude, it can use an allowed wording such as "Claude Agent" inside its own design.